**Decision guide: where to start a Claude cost search, and which extra probes to run**

A cost search over Claude models tests cells, each one a model tier at an effort level, against an eval with a quality floor. Entering from the cheap end of that grid is defensible in two situations.

**You already run a current-generation model with a tuned prompt and only want to trim.** Sweep effort downward from your present setting. Always add one probe of the next tier up at low effort. Without it, a bottom-up sweep that finds quality fine and cost high has no trigger to escalate, and a cheaper, better cell one tier up goes untested. Tier order is not a reliable guide to cost order, since the measured cost bands of adjacent tiers overlap. In one program, the top tier at low effort cost about 0.8× and about 1.5× the mid tier at medium effort across two draws, and solved more cases both times. The mid-tier cell was itself a single draw.

**You are migrating with budget for only a cell or two, and the round-0 diagnostic (the initial check before the search) reads "exception class".** Go straight to the same-tier successor model at low effort. You accept the risk of missing an inversion, where a higher tier turns out cheaper.

**You also want to know the best achievable quality.** The cost walk never fires the expensive corner, so a migration that passes early leaves the ceiling unknown. Run one quality-reference cell outside the walk, either the top tier at high effort or the above-grid frontier tier at low effort, and mark it as such in the plan. Tight budgets can skip it.